**Why does Claude see only part of a long background command when it finishes or gets stopped?**

Claude Code 2.1.321 changed background command notifications and TaskStop results so that, for a command over 1,000 characters, Claude is shown only the start and the end of that command. The stated benefit is saving context: the middle of a very long command no longer takes up room in those messages. The shortening applies only past the 1,000-character threshold.